While connecting a hotel booking chatbot to the Claude API, a developer decodes the identity token that the bot's SPIFFE issuer produced. It holds a subject and an audience and satisfies the spec, yet nothing in it says who issued it.

A token can follow the JWT-SVID spec (the SPIFFE format for signed JSON Web Token identities) and still fall short of Anthropic's Workload Identity Federation. Anthropic requires the `iss` and `iat` claims, and the spec mandates neither. The SPIFFE implementation has to be configured to populate both.

With SPIRE, the reference implementation, `iat` is set automatically, and `iss` comes from the `jwt_issuer` server setting:

```text
server {
    trust_domain         = "prod.example.com"
    jwt_issuer           = "https://oidc-discovery.prod.example.com"
    # ...
}
```

Users of another SPIFFE product should check that both claims appear in its tokens.